Getting a `uprof_` ID for someone who uses your Claude-based product takes nothing more than an empty JSON object. Leave out every field, including `access_type`, and the Claude API makes an `application` user profile, the type intended for end customers who use your product. A user profile is how Anthropic separates that customer's requests from yours and from other customers'. The call is `POST /v1/user_profiles` with the body `{}`.